On Monday morning, a developer at a furniture-design app finds that the storage he connected to Claude on Friday no longer works. He built it in a sandbox AWS account, and a weekend job there removes resources that look unused. The job took out one of the access roles.

He had set up customer-owned storage on Amazon S3, the Enterprise Frontier Safeguards feature (in beta) that keeps a workspace's Sealed Safety Data in your own bucket. It depends on three things: the bucket, its encryption key, and the roles that give Anthropic access. If something deletes any of them, the bucket stops working.

That is why a prerequisite for the setup is that no automation deletes those resources. Some test accounts run a cleanup job, so ask the team that manages the cloud account before creating anything in it.